**Is `name` on a Claude Platform user profile just a display label? I was going to put internal nicknames there.**

It isn't a free-form label. If you send `name` on a user profile, the Claude API record for one end customer, use that customer's real-world name. For a company, that means its legal name, if you know it. The field is optional, and there's a substitute for names you can't share: leave `name` out and send `external_user_details.name_hash`, a hash of the name that you compute yourself. For your own stable identifier for the customer, use `external_user_details.reference_id`.